To avoid repeats after a reconnect, the author of a language-tutoring site compares the text of each agent message with earlier ones. The trick fails when the tutor says "Correct!" twice on purpose, since the second reply gets dropped.

Every event in a Claude Managed Agents session has an ID, and the ID is the right thing to compare. In the PHP SDK (under `$client->beta`), fill an array keyed by ID while looping over the history. In the live loop, `continue` when the ID is already set; otherwise mark it as seen and handle the event. Here `$stream` was opened with `streamStream()` before the history was listed.

```php
$seenEventIds = [];
foreach ($client->beta->sessions->events->list($session->id)->pagingEachItem() as $event) {
    $seenEventIds[$event->id] = true;
}

foreach ($stream as $event) {
    if (isset($seenEventIds[$event->id])) {
        continue;
    }
    $seenEventIds[$event->id] = true;
    // handle the new event
}
```